There is a way to hand off the setup of an autonomous agent: let Claude Code do it. The agent in question belongs to Claude Managed Agents, which is in beta and whose usual workflow is creating an agent, setting up an environment, starting a session and streaming responses. To have Claude Code set up the agent, give it this command:

```text
/claude-api managed-agents-onboard
```